Consider an old, self-supplied certificate authority (CA) that has 45 days left when you move a Claude Enterprise MCP tunnel to a new one. Returning to it isn't possible, since going back requires the old CA to be active with over 90 days of validity. The same threshold appears at issuing time: server certificates last 90 days each, and a supplied CA expiring before then is rejected. The part of the deployment that issues those certificates and refuses such a CA is the setup component.